256-bit AES is the key type that Anthropic strongly recommends for every new Azure Key Vault key used with Claude's customer-managed encryption keys (CMEK). You request it with `--kty oct-HSM --size 256`, and it requires a Premium vault. RSA keys remain supported. If an RSA key already serves CMEK for you, don't add an AES version to it, because moving an existing key to AES isn't currently supported.